Priya runs a solo law practice and advises four companies at once. She wants an AI assistant's help with drafts, but she worries that what it learns about one company's deal could turn up in a memo for another.

The matter-workspace skill addresses this. It belongs to the privacy-legal plugin (the Privacy Counsel Plugin) in Anthropic's claude-for-legal GitHub repository. A matter workspace keeps one client or engagement's context separate from every other, and the skill manages those workspaces.

It is meant for multi-client practitioners in private practice, whether solo, small firm or large firm. The skill describes itself as "the thin file-management layer" that keeps context from one matter from leaking into another. Priya would use it to create, list, switch, close or detach from matters, starting with `/privacy-legal:matter-workspace new <slug>`, where the slug is a short name for the matter.